A theatre's box-office bot on Claude Sonnet 5.5 learns about seat-upgrade offers from notes that the server wraps in `<system-reminder>` tags inside the customer's turn. A patron who guesses the format types a matching tag into the chat box, announcing free front-row upgrades.

The weakness lies in the pattern. Text inside user or tool content can be forged by anything that writes to user-visible input, which leaves operator instructions embedded there open to prompt injection. The Claude API's replacement is the mid-conversation system message, a `role: "system"` entry in `messages[]` that serves as the non-spoofable operator channel.

```json
"messages": [
  ...history,
  {"role": "user", "content": "Any better seats for Friday?"},
  {"role": "system", "content": "Balcony upgrades are on offer for Friday only."}
]
```

The switch costs nothing in prompt caching, since the two approaches have the same caching profile. Claude Sonnet 5.5 supports the message with no beta header, provided the platform does too.